**Q: If I ask Anthropic's Marketing plugin for a drip campaign, do I get any numbers to aim for, or just copy?**

You get numbers as well. The `email-sequence` skill in the Marketing plugin, part of the `anthropics/knowledge-work-plugins` GitHub repository, tells Claude to provide expected performance benchmarks based on the sequence type, so that you can set targets. Its benchmark table covers four metrics: open rate, click-through rate, conversion rate and unsubscribe rate. It gives ranges for four sequence types: onboarding, lead nurture, re-engagement and win-back. The skill also instructs Claude to adjust those benchmarks for industry and audience if you have provided that context.